RLHF is short for reinforcement learning from human feedback. The technique takes a pretrained language model, one that has completed its initial training on a large unlabeled text corpus, and trains it to act in line with human preferences. Those preferences can include carrying out instructions more effectively or behaving more like a chatbot. Anthropic trained Claude with RLHF to make it a more helpful assistant, and Anthropic's paper on RLHF at https://arxiv.org/abs/2204.05862 gives more detail.